# Code review: moving a Create Session call to Claude Platform on AWS

A pull request ports a script that creates Claude Managed Agents (beta) sessions from `https://api.anthropic.com` to Claude Platform on AWS. The submitted version:

```bash
curl https://aws-external-anthropic.$AWS_REGION.api.aws/v1/sessions \
    -H 'Content-Type: application/json' \
    -H 'anthropic-version: 2026-10-21' \
    -H 'anthropic-beta: managed-agents-2026-04-01' \
    -H "Authorization: Bearer $ANTHROPIC_API_KEY" \
    -d "$BODY"
```

**Keep.** Leaving the body and the `Content-Type`, `anthropic-version` and `anthropic-beta` headers alone is right. The Create Session examples use the same values for them on the Anthropic host, on AWS and on Google Cloud (Anthropic managed). The differences lie in the URL and the authentication, and this change has handled just the URL.

**Change: authentication.** The bearer header with the Anthropic API key should go. Claude Platform on AWS authenticates Create Session with AWS SigV4 request signing, which curl performs through `--aws-sigv4` and `--user`. The last part of the provider string is the service name, and it is `aws-external-anthropic`.

**Change: workspace.** The AWS example says which workspace the request targets by sending `anthropic-workspace-id: $ANTHROPIC_AWS_WORKSPACE_ID`. Add that header.

Suggested revision, following the full AWS pattern:

```bash
curl https://aws-external-anthropic.$AWS_REGION.api.aws/v1/sessions \
    -H 'Content-Type: application/json' \
    -H 'anthropic-version: 2026-10-21' \
    -H 'anthropic-beta: managed-agents-2026-04-01' \
    --aws-sigv4 "aws:amz:$AWS_REGION:aws-external-anthropic" \
    --user "$AWS_ACCESS_KEY_ID:$AWS_SECRET_ACCESS_KEY" \
    -H "x-amz-security-token: $AWS_SESSION_TOKEN" \
    -H "anthropic-workspace-id: $ANTHROPIC_AWS_WORKSPACE_ID" \
    -d "$BODY"
```

Here `$BODY` is the script's existing JSON, in the shape `{"agent": "...", "environment_id": "...", "initial_events": [...], "title": "..."}`.